`supervisor-review-queue`, the professor's review skill in Anthropic's legal-clinic plugin, states its own limits. It does not auto-approve: approval comes from the professor. Nor does it replace the supervision structure that a law school clinic already has. The skill describes itself as "a gate for work product, not a substitute for case rounds, one-on-ones, or watching students in action." It also does not run unless the professor chose it.